# Self-test on Enterprise Frontier Safeguards placement

These exercises cover Enterprise Frontier Safeguards (EFS), in beta on Claude Platform. PHI means protected health information, BAA means Business Associate Agreement, and ZDR means Zero Data Retention.

**1. A company has or needs a BAA and has no Legacy ZDR. How many organizations does the layout involve, and what runs in each?**

Two. One has no PHI in any workspace and runs EFS. The other is separate, has HIPAA readiness turned on, and runs the workloads with PHI.

**2. What does HIPAA readiness require, and how does that affect EFS on other clouds?**

It requires a BAA with Anthropic. With one, EFS is not currently available on Claude Models on Google Cloud (Google managed) or Amazon Bedrock. A customer already using EFS on either should ask its Anthropic account team before turning on HIPAA readiness.

**3. With a BAA and Legacy ZDR, is it safe to link the current organization from another one in the Verification Portal?**

No. The current organization might already hold PHI, so it must not receive the no-PHI record, which is Anthropic's record that an organization doesn't process PHI. Linking it from another organization, answering **No** to its PHI question and requesting the record are all to be avoided.

**4. Which storage services can hold the EFS bucket, and is any region preferred?**

Amazon S3 and Google Cloud Storage, each in a supported region. For Amazon S3, Anthropic recommends `us-east-1`.

**5. What should be requested early when an AWS organization blocks outside accounts with resource control policies (RCPs)?**

An exception for Anthropic's AWS account.